**Does Whatagraph Marketing bring its own connection to Whatagraph? I assumed I'd have to find a separate connector.**

You don't need to look for a separate one, because a Whatagraph connector is part of what the Whatagraph Marketing plugin for Claude includes. That connector connects to `mcp.whatagraph.com`. It is listed under what the plugin includes, next to items such as daily-check, budget-pacing and portfolio-check, and the plugin's marketing playbooks for Google Ads, Meta, GA4, LinkedIn, TikTok and more are built on your Whatagraph data.